**Managed MCP servers across permission policies (Enterprise Admin Console)**

Managed MCP servers add up across per-group permission policies. In the Enterprise Admin Console for Claude Desktop 3P, a user with several policies gets every server that any of them selects, regardless of rank. For example, the first policy turns Code off and selects the wiki server, and the second sets a token limit and selects the tickets server. A user in both groups has Code off, the token limit, and both servers.